`claude_file_` IDs drive the two-step Compliance API cleanup (Claude Enterprise only) of files that Claude gave a user. While the chat exists, call Get chat messages and collect the IDs in `generated_files` and in `files` on assistant messages. They are not returned after the chat is deleted, and the set might miss some files that remain. Then pass each ID to Delete file, before or after the chat delete. Delete file removes the file even if another chat or project uses it, and returns 404 for one that is already deleted.